**`/code-review` on Opus 5.5 and Fable**

`/code-review` changed in Claude Code 2.1.348, released December 15, 2026. In the terminal and in the cloud, when running on Opus 5.5 or Fable below max effort, the command began to look for missed bugs and to hide minor findings. Either `--include-nits` or `--include-pre-existing` showed the hidden findings:

```
/code-review --include-nits
```

The change was stated for those two models and for effort below max.